Significant efficiency gains across the value chain, achieved by optimizing processes, are what Sanofi says it is seeing from its enterprise-wide use of AI. Most Sanofi employees reach that AI on a daily basis through an internal app called Concierge. The AI inside the app is Anthropic's Claude, combined with Sanofi's internal knowledge libraries, and Sanofi says this pairing has become integral to its AI-driven transformation.